**Our MCP authorization token gets refreshed mid-conversation. Will the new token break the Claude message thread we're in?**

A new token is fine. With message threads (a beta Claude API feature, header `message-threads-2026-08-12`), an MCP server's authorization token can change between requests. It is the one exception inside `mcp_servers`, which is otherwise a fixed field that must match the create request.

You have to send `mcp_servers` on each request that uses it anyway, because the API doesn't store MCP server URLs or authorization tokens for a thread. It doesn't store the container `id` either, so include `container` on every request that uses it. The `skills` in `container` are fixed and must keep their original values.